`.expiresInSeconds(...)`, called on `FileUploadParams.builder()` in the Anthropic Java SDK, attaches a lifetime to a file as it goes into the Claude Files API. The seconds are counted from the upload. The Files API is out of beta, and `client.files()` works without a beta header on SDK 2.56.0 or later. This setting is not a guaranteed-deletion control.

```java
FileMetadata meta = client.files().upload(
    FileUploadParams.builder()
        .file(Paths.get("/path/to/doc.pdf"))
        .expiresInSeconds(7200L) // 2 hours from upload
        .build());
```